Rows that sum correctly today don't prove that last month's figures are settled. For a Claude Enterprise organization charging back by claude.ai project or by a project tag value such as a cost code, an earlier month's total can still shift, and there is no set day after which it stops. Keeping a saved copy of each monthly report lets you compare it with a later request for that month. This applies to the Usage and Cost Analytics API's beta reports by project and project tag.